Structured outputs, which constrain Claude's output to a JSON schema, have stable status. The feature is stable on the Claude API, on Amazon Bedrock (including bedrock-runtime), on Claude Platform on AWS, on Claude Models on Google Cloud in both the Anthropic managed and the Google managed offering, and on Microsoft Foundry. Supported models include Claude 5.5 and earlier ones such as `claude-haiku-5-5` and `claude-fable-5-2`.